**CORS preflight test for a Claude for M365 connector**

The CORS preflight test is a `curl` command that IT admins run from a terminal when deploying the Claude for M365 Office add-ins on a third-party platform. It shows how an MCP connector server answers the browser's `OPTIONS` preflight.

```bash
curl -si -X OPTIONS https://mcp.example.com/mcp -H "Origin: https://pivot.claude.ai" -H "Access-Control-Request-Method: POST" -H "Access-Control-Request-Headers: content-type,mcp-protocol-version"
```

As written, it requests `content-type` and `mcp-protocol-version`, the two headers the add-in sends to every server. Extend `Access-Control-Request-Headers` with any other header that applies: `mcp-session-id`, `authorization`, or a name from the entry's `headers`.